**Q: Our notes say one old-versus-new difference is deliberate. I assume that with the Code Modernization plugin a human has to approve that, and Claude won't mark it for us. Correct?**

Correct. In `/code-modernization:modernize-verify`, a difference that the notes call intended is recorded by a person, and Claude never does it. There are three places to record it. The first covers an input once: an entry at the top of `fresh-cases.json`, the file listing the cases for inputs that development did not use, mapping the input id to a reason:

```
"approvedInputs": {"F23": "why"}
```

The second is `approvedDifference` in a single case. The third is the table in `BASELINE.md`. On a re-run, Claude keeps `fresh-cases.json` and any `approvedDifference` a person added.